**Coordination work as a Claude Tag responsibility**

Coordination work is one shape of standing responsibility in Claude Tag, where a standing responsibility is a job that Claude pursues on its own in a channel over days or weeks. It fits a launch or an event with many threads. Claude reads where decisions land, keeps trackers updated, reminds owners as dates approach, and flags what has slipped.